**Q: Once I've designed an app interface in Claude Design, which partner platforms say they can take it to a working product?**

Four partners described app-building connections to Claude Design. Replit said its Claude Design MCP integration lets builders design on-brand apps in Claude Design and then build, refine, and ship them in Replit. Lovable said people can bring their ideas to life inside Lovable as production-ready applications. Vercel said designers and developers can take a first concept to a polished, on-brand interface and push it straight to Vercel to ship. Wix said Claude Design connects to Wix Headless, giving designers a straight path to Wix's backend infrastructure without leaving their creative process. Each description is the partner's own statement.